**Strict tool schemas on the Claude API are cached too**

*Schema caching is a structured outputs thing, as far as I know. My tool definitions with the strict flag wouldn't be affected, would they?*

They are affected. Strict tool use, enabled with `strict: true` on a tool in the Claude Messages API, uses the same grammar pipeline as structured outputs and shares its retention. The JSON schema is cached for up to 24 hours since it was last used, and your prompts and Claude's outputs are not stored.

That makes it "Yes (qualified)" for zero data retention (Legacy ZDR and the beta Enterprise Frontier Safeguards ZDR) and eligible for HIPAA readiness. The warning carries over as well: protected health information (PHI) must not be included in JSON schema definitions.